Provisioning a service account, such as an identity for CI, narrows the choice of admin credential in a Claude Console organization. An OAuth token with the `org:admin` scope can make those Admin API calls, so pick it for that work. The key that organization admins generate under Claude Console → Settings → Admin keys cannot: service accounts and workload identity federation fall outside its coverage, although it handles everything else. That credential, recognizable by its `sk-ant-admin01-` prefix, is called an Admin API key.